**Q: Need OpenTelemetry set up and data flowing into Honeycomb. Which skill in the Honeycomb plugin?**

Use `otel-instrumentation`. In the Honeycomb plugin from the Claude plugin marketplace, that skill handles three things: OpenTelemetry SDK setup, custom instrumentation, and sending data to Honeycomb. It lists trigger phrases, which are request wordings it responds to, and these include "instrument my app", "add tracing", "set up OpenTelemetry", "configure OTel" and "add custom spans". If the application is a GenAI/LLM application, the plugin has a separate skill for it, `otel-genai-instrumentation`, which includes content capture and agent failure detection.